A graduate student named Lucía has written a function that ranks her lab's data utilities by how well they match a sentence. She now needs the request that connects it to Claude on each turn. The Claude Cookbook recipe "Tool search with embeddings" (November 24, 2025) shows that request in the Python SDK:

```python
MODEL = "claude-sonnet-5-5"
claude_client = anthropic.Anthropic()

response = claude_client.messages.create(
    model=MODEL,
    max_tokens=1024,
    tools=TOOL_LIBRARY + [TOOL_SEARCH_DEFINITION],
    messages=messages,
    extra_headers={"anthropic-beta": "advanced-tool-use-2025-11-20"},
)
```

`TOOL_LIBRARY` is the list of her tool definitions, and `TOOL_SEARCH_DEFINITION` describes `tool_search`, the tool that Claude calls to discover the others. `messages` holds the conversation so far. The beta header enables tool definitions in tool results. Lucía makes this same call once per turn, with a longer message history each time, and the client reads her key from `ANTHROPIC_API_KEY`.